The Claude Cowork EDR sensor beta, announced November 2, 2026, puts an endpoint detection and response (EDR) sensor inside the virtual machine where Cowork runs code. Once there, the sensor reports the activity it detects to the tools the security team already uses. The sensor doesn't block that activity.